`too_many_report_groups` is an error code that `GET /v1/organizations/cost_report`, the Claude API's legacy cost endpoint, returns with HTTP status 400. It appears in the response body as the value of `error.details.error_code`. The cause is a day in the report that has usage in more groups than the report can return. The error message itself names the endpoint to use instead.